# Questions about output and headers in the `ant` CLI

`ant` is the command-line tool for the Claude API. These answers cover options that script authors tend to mix up.

**Are `--format raw` and `--raw-output` the same thing?**
No. `--raw-output` removes the JSON quotes from string results, in the manner of `jq -r`. `--format raw` prints the response body's JSON bytes as they are and turns off auto-pagination.

**Why does my `--transform` expression miss the item fields when I list with `--format raw`?**
`--transform` reshapes a response with a GJSON path, and on list endpoints it normally runs on each item. Under `--format raw` it runs on the pagination envelope, the object that wraps the items. To work per item on the beta agents resource, use another format:

```bash
ant beta:agents list --transform "{id,name,model}" --format jsonl
```

**Which header carries my API key?**
The CLI sends it in `Authorization`.

**My gateway requires the key in `X-Api-Key`. What do I change?**
Add the line `X-Api-Key: <key>` to the `ANTHROPIC_CUSTOM_HEADERS` environment variable, which needs the latest version of `ant`. Then unset `ANTHROPIC_API_KEY` and `ANTHROPIC_AUTH_TOKEN`, so that `Authorization` isn't sent as well. A command that uses `--profile` ignores that `X-Api-Key` line unless a key or token is piped to it.

**Why are my custom headers absent on Google Cloud?**
On Claude Models on Google Cloud (Anthropic managed), `ant` ignores `ANTHROPIC_CUSTOM_HEADERS`, and custom headers are not available.